**Our Claude Enterprise contract has a mix of Standard and Premium seats. Is it true those are going away?**

Yes. Anthropic is retiring both the Standard seat and the Premium seat for Claude Enterprise. One seat type, called the Claude Enterprise seat, replaces the two of them, so an organization no longer holds a mix of tiers. The billing model changes along with it: usage on a Claude Enterprise seat is billed at API sticker price. Once your organization is migrated, every seat that used to read Standard or Premium is a Claude Enterprise seat, and your users' consumption is charged at that API rate.